**How the middleware sends the fallback credit token: `best_effort`**

`best_effort` is the `mode` value that the Claude SDKs' beta client-side refusal fallback middleware uses for the fallback credit token, the token that a refusal can carry when the `fallback-credit-2026-07-01` beta is sent.

```json
"mode": "best_effort"
```

Under this mode, a token that fails does not cause the retry on the fallback model to fail.